**Q: I thought setting `prependPlugins` to an empty list in Claude Code only re-enabled the mod hooks that were being skipped. Is there more to it?**

Considerably more. Leaving `sec-default@builtin` out of `prependPlugins` in managed settings removes the built-in guard, the mod that Claude Code loads ahead of every user-installed mod. An empty list is enough:

```json
{
  "prependPlugins": []
}
```

Users' mod hooks then run on the events that the guard passed over, such as `classic.Stop` and `prompt.section`. You lose the whole guard, though: a user's mod can do what the guard otherwise stops, such as rewriting the system prompt, and the guard's options, including `allowManagedModsOnly`, no longer apply. To unblock a single mod and keep the guard, install that mod as your organization's own.